Something puzzles Sofia, an operations lead at a travel booking startup. She never added a certain service account to the default workspace, yet a membership she does not remember creating appears at the very top when she lists the account's workspaces.

That entry is expected behavior of List Workspaces For Service Account, the beta Claude API endpoint at `GET /v1/organizations/service_accounts/{service_account_id}/workspaces`. When a service account has no explicit membership in the default workspace, the endpoint returns its implicit membership there, marked `implicit: true`. The implicit entry is always placed first on the first page. To tell it apart from memberships that were explicitly assigned, Sofia checks the `implicit` field on each entry. The listing requires an OAuth access token with the `org:admin` scope, and an Admin API key will not be accepted.